For building dashboards on Better Stack data, Claude has a set of dashboard and chart tools: `chart`, `chart_building_help`, `create_dashboard`, `add_dashboard_section` and `add_chart_to_dashboard`. A second set concerns chart alerts and contains `create_chart_alert`, `chart_alert`, `chart_alerts` and `chart_alert_help`. Both sets belong to the tool list of the Better Stack plugin for Claude, an observability plugin in the Claude plugin marketplace.